**Deployment targets for the tunnel stack**

The tunnel stack for a Claude Enterprise MCP tunnel has two kinds of home. On Kubernetes, it deploys with Helm, Argo CD, `kubectl apply`, or Kustomize. On a Linux host, it is set up with Docker Compose instead. The Kubernetes path lists these tools as prerequisites: `kubectl`, Helm 3.19 or later, cosign 3 or later, and OpenSSL 3. Its commands are run in bash or zsh.